The fold step of Anthropic's single-agent-loop-kit does not always produce a skill. Once a subagent's prompt has been sorted line by line, with limits moved into tools, facts into reference material and persona text deleted, there may be nothing left for the skill body. In that case no skill is written. The kit notes that a thin subagent often turns into tools alone, and it calls that a good result.